# Questions and Answers on How Claude for Law School Clinics Is Organized

**What skills does the plugin contain?**
Claude for Law School Clinics, published as `legal-clinic` in Anthropic's claude-for-legal repository, lists 13 skills. Three are for the professor: cold-start-interview (one-time setup), build-guide (a per-practice-area guide) and supervisor-review-queue (the optional formal review workflow). Two bracket the term: ramp onboards students and semester-handoff offboards them. The remaining eight support casework: client-intake, draft, memo, research-start, status, client-letter, deadlines and client-comms-log.

**What happened to `form-generation` and `plain-language-letters`?**
Both are deprecated. The former redirects to `/draft`. The latter redirects to `/client-letter` together with `/status client`.

**Can a clinic change its supervision model after setup?**
Yes. The supervision model is the professor's choice of how student work gets reviewed, first made in the cold-start interview. It can be altered later by editing the configuration file:

```
~/.claude/plugins/config/claude-for-legal/legal-clinic/CLAUDE.md
```

**Will an update overwrite that file?**
The configuration survives plugin updates, because it is stored at a path that does not depend on the plugin version.

**Which ethical framework do the skills work within?**
They work within ABA Formal Opinion 512 (2024). The plugin's README condenses the opinion into one permission and five duties. Lawyers may use generative AI. In doing so they must ensure competence in the technology, keep matters confidential, supervise what it produces, communicate with clients about AI use where appropriate, and verify before relying on it. The README says the plugin's labels, confidence indicators, verification prompts and the explicit non-authority of its research outputs are built for this model.